Lena's agent for a wedding-planning startup is supposed to email vendors, but the email integration is not set up yet. She wants to test the agent without building something she must later throw away. The launch-your-agent skill for Claude Code (anthropics/launch-your-agent) handles this by mocking the connector. In this skill, a mock takes one of two forms: an outbox of schema-true payloads, meaning messages shaped as the real endpoint expects, or a stubbed custom tool that stands in for the real one. The patterns and typical endpoint schemas are in `references/mock-connectors.md`. The purpose is to keep the next step small: the following version of her Claude Managed Agents build, v1, is just the swap to the real MCP server plus a vault.